**Worked example: a tenant whose landlord mentions ICE**

This hypothetical follows the instructions in `/legal-clinic:client-intake`, the intake skill of the legal-clinic plugin in Anthropic's anthropics/claude-for-legal repository. A student at a clinic that handles several practice areas sits down with a new client.

**Routing.** Clients know their problem but may not know its legal category, so the intake opens with: "Tell me what's going on — what brought you to the clinic today?" The client says she received a notice from her landlord after asking for repairs. That answer routes the intake to housing.

**Checking for a guide.** The area was unknown when the conversation started, so the skill tells Claude to re-check `~/.claude/plugins/config/claude-for-legal/legal-clinic/guides/<practice-area>.md` now. A supervisor's guide there would supply the intake questions, red flags and good-fit criteria in place of the generic defaults. Suppose this clinic has neither a housing guide nor a housing template.

**Housing questions.** The default list applies. It asks whether the housing is private, subsidized or public, and what happened: a notice, a lockout, a conditions problem or a deposit dispute. It goes on to lease terms and payment history, then habitability, meaning repairs requested, the landlord's response and documentation. The notice date and any court date come last.

**A cross-area cue.** Partway through, the client says, "The landlord said he'd call ICE." ICE is the immigration enforcement agency, and Step 3 of the workflow lists this statement as flagging housing, immigration and a possible retaliation claim. A more general remark about being worried over immigration status would also flag an immigration issue, even in a housing intake.

**The summary.** Claude is to record every cross-area issue so the student sees it. The professor decides whether the clinic handles the immigration matter, refers it or does both.